**Setting default effort, starting model and model catalog in Claude Desktop**

A default effort level for models, chosen from `low`, `medium`, `high`, `xhigh` and `max`, became an administrator setting in Claude Desktop on 2026-09-15 with v2.110.0. JSON configuration holds it at `models.defaultEffort`, and its MDM (device management) key is `defaultModelEffort`. To always start with the default model, the boolean is `models.alwaysStartWithDefault`, or `alwaysStartWithDefaultModel`. Model catalog metadata is governed by the boolean `models.catalogEnabled` (`modelCatalogEnabled`), and the catalog's URL is the string `models.catalogUrl` (`modelCatalogUrl`).

```json
{
  "models": {
    "defaultEffort": "high",
    "alwaysStartWithDefault": true
  }
}
```